**I run Claude Code over SSH. After signing in, my browser lands on a `localhost` address with a connection error. Do I have to fix that before I can log in?**

No. In WSL2, SSH sessions, or containers, you can finish the OAuth login even when no browser opens or the `localhost` page fails. Use the separate login URL that the terminal displays above its paste prompt:

1. Press `c` at the interactive login prompt to copy the URL, or select it in the terminal. If you ran `claude auth login`, copy the URL it prints.
2. Open that URL in a browser on your local machine and sign in. The browser shows a code instead of returning to `localhost`.
3. Paste the code at the terminal prompt beginning `Paste code here`.